**`beta_model_info.allowed_fallback_models`**

`beta_model_info.allowed_fallback_models` is a field of the Models API (`beta/models`) that holds a Claude model's permitted fallback models, the models allowed to take over requests it declines. It is returned on the Claude API, Claude Platform on AWS, and Claude Models on Google Cloud (Anthropic managed). The field appears when the request sends a `server-side-fallback` beta. Sending only a `fallback-credit` beta omits it from the response.